**Two same-role entries in a row in an Inference hooks transcript**

Validation that insists on a user turn, then an assistant turn, then a user turn can fail on legitimate traffic from Inference hooks, the Claude Enterprise feature that sends conversations to your server for a verdict. When nothing in a turn is eligible to be sent, Anthropic drops the whole turn and leaves no empty entry in its place. Neighboring entries may then share a role. Write the parser for `messages` with no assumption of strict alternation.